**Where `interactive` and `managed` appear in role permissions**

The authentication-method actions `interactive` and `managed` appear in the Claude API's List RBAC Role Permissions output (role-based access control, limited to Claude Enterprise organizations) on grants that apply to a whole connector or to all connectors. Grants at those two levels can also hold `use` or `always_allow`, the tool-access actions, or `grant`, the OAuth scope action. The resource types with this full set of five actions are `connector`, for a single connector, and `all_connectors`.

```json
{
  "action": "interactive",
  "resource": { "type": "connector", "connector_id": "<connector ID>" },
  "type": "rbac_role_permission"
}
```